**Q: Hang on, my tool description is sitting right there in a span. Isn't Metadata only supposed to be all numbers and IDs?**

That's expected. Metadata only, the default content mode for Claude API OpenTelemetry tracing, keeps model prompts and responses out of spans, but it doesn't remove all text. Text that you chose yourself still appears, for example the names and descriptions of your agents and tools and the names of your MCP servers. Alongside that, each span (one step in a trace) can carry identifiers, timing, status, and token counts. In the Anthropic SDK this mode is `metadata_only`. The other mode, Full content, adds prompts and responses on top of all this.